An IT administrator, Farid, gets a ticket from a backend engineer who cannot message a remote coding task from the terminal. The pasted output reads `Cloud sessions are disabled by your organization's policy. Contact your organization admin to enable them.`

When Claude Code prints this after `claude --cloud <session-id>`, the organization's `allow_remote_sessions` policy is off. Cloud sessions are Claude Code sessions that run on cloud infrastructure, and this policy governs whether the organization allows them, so the message directs the engineer to an admin. Farid now knows that `allow_remote_sessions` is the setting to look at. One variant needs a different reading: if the message instead names a credential the session is using, the issue concerns sign-in, since cloud sessions use the claude.ai login.